Submitting a vacation, sick or PTO (paid time off) request to UKG can be done from Claude, and so can checking a leave balance or seeing where a request stands. A user can also look back at accrual history, the record of how leave was earned or used. These leave tasks are covered in the UKG Anywhere plugin for Claude by Time Off & Accruals, whose identifier is `time-off-skill`.